`tool.office_error_code`, on the Claude for M365 add-in's `agent.tool_execution` span, holds the error code from Microsoft's Office.js API. It is set mainly on failed `execute_office_js` calls, with values such as `PropertyNotLoaded` or `InvalidArgument`. A code that the add-in does not recognize is recorded as `other`, and the attribute is absent when the error has no such code, as with a JavaScript error in the script. One value, `blob_not_found`, is the add-in's own, for a script that tried to attach an image but had none. The span, sent to a custom OpenTelemetry collector, also carries the boolean `tool.success` and, on failure, the classification `tool.error_type`.